**Collaboration and Autonomy in Asana AI Teammates**

Asana launched Asana AI Teammates, AI agents that work inside Asana, powered by Claude Opus 4.6 and Claude Managed Agents. Anthropic published a Q&A with Arnab Bose, Asana's Chief Product Officer, covering his views on collaborative agents and Asana's reasons for choosing Claude as its model layer. Much of the product's design follows from one argument Bose made there.

The market, in Bose's account, assumes that collaboration is a constraint on an agent's autonomy. He called that assumption backwards. Asana had watched autonomous agents struggle with work-related tasks, and Bose placed the cause in missing context rather than in models that were not smart enough. His conclusion was: "Collaboration is what makes real autonomy possible."

Bose also explained why the industry went the other way. Individual-first AI, where each person has a separate assistant, became the default because it is the easiest problem to solve technically. At enterprise scale, he said, the thing that breaks is coordination, and AI actually raises the "coordination tax." A marketing manager with an agent can draft a brief in five minutes and still stall on rounds of reviews and on syncing with a launch timeline that several teams depend on. When everyone's assistant works independently, Bose said, the result is more fragmentation.

An AI Teammate is placed inside the shared work instead. It has its own Asana account, like any other colleague. A person puts it to work by assigning it a task, by @mentioning it in a comment, or by triggering it through a workflow rule. According to Bose, Teammates "don't generate and disappear"; they operate within the project structure, permissions and workflows the team already uses.